`agents`, `skills`, `outputStyles`, `workflows`, and `experimental.themes` are the path-only fields of a Claude Code plugin manifest, `plugin.json`. Each takes a single path or an array of paths, relative to the plugin root. What a path may point to varies: `agents` needs `.md` files, `skills` needs directories, and `outputStyles`, `workflows`, and `experimental.themes` take either a directory or a file.

```json
{
  "agents": ["./custom-agents/reviewer.md", "./custom-agents/tester.md"],
  "skills": ["./extra-skills/", "."],
  "outputStyles": "./styles/"
}
```